**Shaping how Claude reasons about a request in Claude Code**

Guidelines meant to influence Claude's reasoning, or knowledge meant to inform the way it handles a request, are not operations to run when a file is saved or a tool is called. Hooks, the event-driven option in Claude Code, are for those operations. Content that guides Claude's thinking belongs in a skill, which activates according to the user's request.